Sometimes the right response to a failed summary is to keep the conversation history as it is and carry on. With on-demand compaction, the Claude API beta enabled by `compact-2026-09-04`, two outcomes call for this. A summarization call that finishes without producing text reports `stop_reason` `"end_turn"`. One that is declined, since it falls under the same safeguards as your other requests, reports `"refusal"`; to learn which policy category applied, read `stop_details`.